**How to stop using Google to log in to the Claude Console**

With "Continue with Google," you log in to the Claude Console by entering your Google email address and password in a modal and clicking "Next." If you have authenticated this way before and no longer want to, you can unlink your Google account and rely only on the emailed login link.

**Unlink the Google account**

1. Find "Claude by Anthropic" in the list and click it.
2. Click "See details."
3. Click the "Stop using Sign in with Google" button.

**Log in afterward**

There is no step for choosing a replacement password, because a dedicated password for a Console account can't be created at this time. You request a login email from the Console login page instead. When you click the link on the same device that you used to make the request, it redirects you automatically to your logged-in Console account.

**If the login email is missing**

Since you now depend on that message, know where to look when it doesn't show up. Search your spam and junk folders for mail from @mail.anthropic.com, and check your server's quarantined emails. Add @mail.anthropic.com to the whitelist in your email settings. After a few minutes, attempt the login again.